Two tools, `vehicle-listing-search` and `vehicle-listing-detail`, make up the tool list of one car-shopping plugin in the Claude marketplace. Both identifiers begin with `vehicle-listing` and are written in lowercase with hyphens. They belong to CarGurus, the plugin through which a Claude user finds a new or used car by describing it in plain language.